A cinema chain's showtime assistant lives in a cluster where a tool continuously makes the running state match a repository. Ahead of a manual rollback, the on-call engineer wonders whether that tool can stay on, and if not, when to switch it back.

During a Kubernetes redeploy of self-hosted Claude Managed Agents, it should be off. Automated sync in a tool such as Argo CD can undo the engineer's changes and restart components that were stopped on purpose, like the dispatcher and the servers. She disables automated sync before replacing the new release with the old one.

Turning it on again has two conditions. Everything must be running again, and what the tool syncs from must match what she actually deployed. Until both hold, automated sync stays off.